Fatima's automation at a real estate firm tried to retire an old credential and logged nothing but "403". She has been guessing at the cause from that number alone, and her error handler throws the response body away.

The body is where the detail lives. For the Claude API's Revoke API Key endpoint, `POST /v1/organizations/api_keys/{api_key_id}/revoke`, each specific error code appears as the value of `error.details.error_code` in the response body. The path runs from `error` to `details` to `error_code`.

This matters because the endpoint's two specific codes, `api_key_requester_unconfirmed` and `sandbox_egress_restricted`, share HTTP status 403. Fatima updates her handler to parse the body and log `error.details.error_code` next to the status. She keeps a fallback branch too, because the endpoint can also return the general HTTP errors.